A dental lab's developer sees Claude's calls to the case tracking tool fail, some with status 421 and others with 308. His first plan is to reinstall the networking piece that sits in front of the tool.

That piece is the proxy of an MCP tunnel in Claude Enterprise, which carries Claude's requests to an internal Model Context Protocol (MCP) server. Reinstalling it misses the cause, because the proxy hands back the server's response unchanged. A `request completed` line with either kind of status records what the tracker itself answered.

For 421, he corrects the server's settings by adding the host and port of the route's internal URL to its allowed hosts. For 301, 302, 307, or 308, he corrects the connector URL in claude.ai so that it holds the final path, including any trailing slash. Research preview tunnels need release 3.0.0 or later for these steps to apply.